**A channel ID that used to work now returns `404`**

If requests to the Claude Tag API with a once-valid `slch_` ID start coming back as `404`, that is the expected result for a Slack channel that has been removed from Claude Tag. The status doesn't prove that all deletion has finished: only settings and Bundle attachments disappear immediately, while background deletion handles the remainder. The API is a beta, and access is limited to Claude Enterprise organizations.